# Worked example: finding the newest workspace on a destination's list in Google Cloud

An administrator using Claude on Google Cloud (Anthropic managed) wants to know which workspace is the newest entry on a telemetry destination's workspace list. The List Telemetry Destination Workspaces endpoint, from the beta organization part of the Claude API reference, answers this directly because it lists a destination's workspaces newest entry first.

The request goes to `claude.googleapis.com` under the administrator's project, and the bearer token is a gcloud application-default access token:

```bash
curl https://claude.googleapis.com/v1/projects/$ANTHROPIC_GOOGLE_CLOUD_PROJECT/locations/global/claudeOrganization/invoke/v1/organizations/telemetry_destinations/$DESTINATION_ID/workspaces \
    -H 'anthropic-version: 2026-10-21' \
    -H "Authorization: Bearer $(gcloud auth application-default print-access-token)"
```

As written, the call uses the default page size of 20 entries. Since only the top entry matters here, the administrator could append `?limit=1` to the URL. One is the smallest value `limit` accepts, and 1,000 is the largest.

A 200 response has this shape, shown with placeholder values:

```json
{
  "data": [
    {
      "created_at": "2019-12-27T18:11:19.117Z",
      "telemetry_destination_id": "telemetry_destination_id",
      "type": "telemetry_destination_workspace",
      "workspace_id": "workspace_id"
    }
  ],
  "next_page": "next_page"
}
```

The answer is the `workspace_id` of the first item in `data`. The same item holds a `created_at` timestamp, the `telemetry_destination_id` of the destination, and a `type` of `"telemetry_destination_workspace"`.

Two cautions apply to the result. The workspace at the top could be archived, because archived workspaces are part of the list. And if the destination's `workspaces.type` is `all`, there is no first item at all, since that kind of destination has no list and its page is empty.